**Planted instructions found several turns too late**

A file read by a tool contained planted instructions, and the developer spots them only after Claude has made more tool calls. Those calls might have followed the injection, so check each one and reverse what you need to. The history needs cleaning too. In a Claude API conversation on a model with preserved thinking, such as Claude Sonnet 5.6, delete all `thinking` and `redacted_thinking` blocks after the bad output, and overwrite the output with something brief like "Removed." The `tool_result` block itself remains, since the matching `tool_use` requires one.